The feature named search result content blocks entered beta on the Claude API on July 3, 2025. Anthropic built it to enable natural citations in RAG (retrieval-augmented generation) applications, which retrieve material and pass it to Claude. At launch, a tool could return its search results with proper source attribution, and Claude automatically cited those sources when it wrote a response. A developer turned the feature on during the beta period by sending the beta header `search-results-2025-06-09` with the request.